**Checklist request: which claims in a JWT-SVID must I eyeball for Claude API federation, and what values?**

Three of them, in the decoded payload of the JWT-SVID, the signed token that identifies a SPIFFE workload:

- `iss` should equal the OIDC Discovery Provider URL you registered with Anthropic as the federation issuer, such as `https://oidc-discovery.prod.example.com`.
- `sub` should be the workload's SPIFFE ID, such as `spiffe://prod.example.com/ns/inference/sa/worker`.
- `aud` should contain `https://api.anthropic.com`.

SPIRE users get the token from `spire-agent api fetch jwt`. If your identities come from another SPIFFE implementation, fetch a JWT-SVID with that product's CLI or Workload API client, decode the payload in the same way, and inspect the same three claims.